Tenants report repairs through a maintenance chatbot whose Python loop already swaps the entire history for a summary. A new ticket asks that the latest exchanges stay intact, and the developer has to estimate the work.

Moving from the standard compaction loop to keep-tail compaction (Claude Platform, beta, header `compact-2026-09-04`) alters two things. First, the compaction request receives the older messages rather than the whole history. Second, the swap produces the returned message followed by the kept turns, where the standard loop used the returned message alone:

```python
older, recent = history[:split], history[split:]
# compaction call: messages=older
if summary.stop_reason == "compaction":
    history = [{"role": "assistant", "content": summary.content}, *recent]
```

The estimate can exclude the rest. The `stop_reason` check is the same, every request after the swap is the same, and the rules for continuing from the summary apply unchanged.